A Next Twelve Months (NTM) ratio can be built by adding up the next 4 quarterly consensus mean EPS estimates instead of taking one annual number, and its Last Twelve Months (LTM) counterpart by adding up the 4 most recently reported quarters. One earnings preview skill requires exactly that method, with the estimates coming from `get_consensus_estimates_from_identifiers`. That skill is `earnings-preview-single` in the partner-built S&P Global plugin.